**Our admins limit which folders Claude sessions can touch. Can I still quit the app and leave my SSH task running?**

It's better to leave the app connected. A task in a Claude Desktop SSH session can normally keep running on the remote machine after you quit Desktop, but an organization's folder restrictions change that. When your organization restricts which folders sessions may use, Claude can fail to edit or read files while Desktop is disconnected. Keep Desktop connected to the remote machine for the length of the task. If you come back and the session shows `Claude can’t edit files`, start a new session.